# Design note: Previous and Next buttons for a member directory

The directory screen shows an organization's members one page at a time, backed by the Claude API's List Users endpoint, `GET /v1/organizations/users`. This note explains how the screen maps onto the endpoint's response.

**Response fields.** Each call returns an object with four parts:

- `data` is an array of `OrganizationUser` objects, one per member, and it fills the table rows.
- `first_id` is a string or null, holding the ID at the start of `data`.
- `last_id` is a string or null, holding the ID at the end of `data`.
- `has_more` is a boolean.

**Navigation by cursor.** The endpoint pages relative to an object ID, called a cursor. Given `after_id`, it returns the page that immediately follows that object; given `before_id`, it returns the page that immediately precedes it. The screen therefore stores both IDs from the current response. Next sends `last_id` as `after_id`, and Previous sends `first_id` as `before_id`.

**Reading `has_more`.** The flag refers to the direction that was requested. After a request with `after_id`, a `false` value means nothing further lies ahead, so Next is disabled. After a request with `before_id`, a `false` value means nothing lies earlier, so Previous is disabled. The screen must remember which way it last moved in order to apply the flag to the correct button.

**Null cursors.** When `first_id` or `last_id` is null, the matching button has no ID to send, and the screen disables it.